**Office updates reset `OfficeWebAddinDeveloperExtras`**

`OfficeWebAddinDeveloperExtras`, the macOS setting that adds **Inspect Element** to an Office task pane, does not reliably stay set. According to the debug command of Anthropic's `claude-for-msft-365-install` plugin, Office updates silently reset this setting, which the command calls gate 1 of three for inspecting the Claude Office add-in. The fix is to quit the app and run the writes again:

```bash
defaults write com.microsoft.Excel OfficeWebAddinDeveloperExtras -bool true
defaults write com.microsoft.Powerpoint OfficeWebAddinDeveloperExtras -bool true
defaults write com.microsoft.Word OfficeWebAddinDeveloperExtras -bool true
```